An accuracy percentage in a tool evaluation report comes from adding up per-task scores, dividing by how many tasks produced results, and multiplying by 100. Mean duration and mean tool usage are plain averages of the `total_duration` and `num_tool_calls` fields, while the total tool call figure is the undivided sum of `num_tool_calls`. The Claude Cookbook "Tool evaluation" notebook (September 10, 2025) performs this arithmetic in Python inside `run_evaluation`, after all tasks have finished and their dictionaries are in `results`.

```python
correct = sum(r["score"] for r in results)
accuracy = (correct / len(results)) * 100
average_duration_s = sum(r["total_duration"] for r in results) / len(results)
average_tool_calls = sum(r["num_tool_calls"] for r in results) / len(results)
total_tool_calls = sum(r["num_tool_calls"] for r in results)
```